**Two storage fields on one card**

Partway through configuring a workspace for a farm-equipment troubleshooting bot, a developer sees two places to pick storage and plans to leave both blank until a bucket gets provisioned next sprint.

The **Enterprise Frontier Safeguards** card (EFS is in beta) has exactly these two settings:

1. **Sealed Safety Data storage** determines where Anthropic sends Sealed Safety Data: prompts, responses, and model reasoning encrypted in Anthropic's format.
2. **Safety Case and Transcript storage** determines where Anthropic sends Transcripts (readable prompts and responses) and Safety Cases.

The first can't be skipped. It's required, and the only choices it presents are your own storage, so no Anthropic-managed option can stand in temporarily. The developer needs the company's bucket ready first. The second setting is optional on Claude Platform, but required on Claude Platform on AWS and Claude Models on Google Cloud (Anthropic managed).